Omar administers Claude for a school district's central office. The billing account has 100 seats on one tier, with 60 held by the curriculum organization and 40 by facilities. He raises facilities to 50, clicks **Save**, and the change is refused. He suspects a bug.

Claude for government is enforcing the size of the pool. On the **Seats** page in the tenant admin portal, a save is rejected when the billing account's organizations would together hold more seats than the pool has for a tier. Here 60 plus 50 makes 110 against a pool of 100. Omar has two ways forward. He can lower curriculum to 50 and save that first, provided no more than 50 people are seated on the tier there, and then raise facilities. Or he can contact Anthropic for more seats in the pool.